**Q: I've built plenty of pipelines, and I assumed "chaining" Claude requests meant splitting up a job and firing all the pieces off at once. Is that right?**

No. A chaining workflow runs its pieces in sequence. The pattern is meant for large tasks that divide into smaller, non-parallelizable subtasks, meaning subtasks that cannot be carried out at the same time.

A social media video tool shows why the order matters. Claude has to select a topic before it can research that topic, the script comes after the research, and the video is created from the script before it gets posted. Each of these becomes its own step in the chain, and the steps run one after the other, from the initial input to the final output.